**Q: When a client's margin shrinks a couple of points, I never know how to explain it so it means something to them. How does Anthropic's Small Business plugin suggest handling that?**

The profit-and-loss (P&L) narrative example in the plugin's month-end-prep skill says to explain margin compression, a shrinking gross margin, in concrete dollars and not just percentages. In the sample, a candle maker's gross margin dips to 60% from 62% in February. The narrative names the cause: the new beeswax supplier is running about 8% higher than the previous one. It then estimates the impact at current volume as roughly USD 200/month, describes that as "not alarming," and suggests a conversation with the supplier or a price comparison before the next order.